**Q: I'm a sell-side analyst. Am I right that the equity research version from the S&P Global tear-sheet skill defaults to one page while the others can run longer?**

That is correct. In the tear-sheet skill of the S&P Global plugin (anthropics/financial-services), the default for Equity Research is 1 page, with the note that "density is the convention." The other three audiences, IB / M&A, Corp Dev and Sales / BD, each default to 1-2 pages. These are defaults, and the user can override them. When content exceeds the target length, the reference file for that audience specifies which sections to cut first.